A garden-center owner has a short promotional video that simply stops when the footage runs out. She wants a closing screen that announces her spring discount and tells viewers to buy, and she has no design skills to lay one out.

Picsart Media Studio, a plugin in the Claude marketplace, can start from a built-in template, so the layout does not begin from a blank canvas. Under the heading "Start from a Template," its listing offers an example prompt that matches her case closely:

"Use the end-card template to make a spring sale outro with a 'Shop now' button."

The prompt names the template (end-card), the purpose (a spring sale outro), and the button text. The result comes back as an editable scene, which she can refine and render again if the wording changes.